The AI Index is the part of Ramp Data that shows how businesses are spending on AI, and the Ramp Data MCP makes it accessible to Claude users. Three tools in the Ramp Data MCP serve the AI Index. All three are named for adoption: one has no suffix, one ends in `_by_sector`, and one ends in `_by_size`.

```
ai_index_get_adoption
ai_index_get_adoption_by_sector
ai_index_get_adoption_by_size
```